**From candidate list to writes: the sequence in tres-invoice-bill-matching**

The tres-invoice-bill-matching skill in the TRES Finance plugin for Claude Code closes an ERP invoice or bill against a TRES ledger transaction. After ranked candidates are shown, it directs Claude through these stages.

1. **Selection.** The user picks a number or types `more`. A number captures `(subTxId, invoiceOrBillId, entityType)`. Typing `more` triggers a new query with looser windows or with hints (a contact name, date or amount) and a fresh list. "None of these" ends the attempt gracefully with no match made.
2. **Deposit account.** Claude reads `depositAccount.id` from the `erpBills` or `erpInvoices` results. If it is non-null, Claude uses it without asking and mentions it in the summary. Otherwise it runs `integrationAccount(integration: <erpId>, first: 100)` and the user chooses among numbered ASSET-type accounts: cash, wallet and crypto GL accounts.
3. **Fiat check.** The sub-transaction's `fiatValue` is compared with the invoice or bill's `origAmount`. Equal values skip this stage. A null, zero or differing value prompts a question about aligning it so the item closes fully, with no default answer and an explicit yes required.
4. **Summary.** A table covers the transaction, invoice/bill, payment account, fiat alignment and ERP sync after the match. It holds readable values only, such as the truncated tx hash, the account name, and the invoice/bill number or customer/vendor name. `subTxId`, `depositAccountId` and the database `entityId` stay in the mutation payload.
5. **Writes.** Once the user approves, `matchApAr` always runs first. `setManualFiatValue` follows only if the user opted in to alignment. `syncSpecificTransactions` comes last, and only after Claude asks. Each result is reported, again by tx hash and account name rather than internal IDs.